A lawn-care scheduling assistant runs on Claude Platform on AWS, and its developer is assembling by hand the call that lists the times Anthropic personnel viewed the app's data. He wants those entries and nothing else.

They are Access Transparency's `anthropic_access` events in the Compliance API Activity Feed. The request is a `GET` over HTTPS:

```
GET https://aws-external-anthropic.{region}.api.aws/v1/compliance/activities?activity_types%5B%5D=anthropic_access
anthropic-version: 2023-06-01
```

He replaces `{region}` with the region of one of his workspaces and signs the request with his AWS credentials instead of using a Compliance API key. His IAM principal needs `aws-external-anthropic:ListComplianceActivities`, and the Compliance API must be on.

The `activity_types%5B%5D=anthropic_access` filter is optional, and it limits the result to Access Transparency events. Its brackets must stay encoded as `%5B%5D`, or the signature won't match.